**Curious what happens behind the scenes: I send "Create a presentation about renewable energy with 5 slides" and slides appear. Who picks the Skill?**

Claude picks it. Suppose your Messages API request uses `claude-opus-5-6`, lists the `pptx` Agent Skill in `container.skills` and enables the code execution tool. Claude then works in this order:

1. It matches your task to the relevant Skill automatically. You asked for a presentation, so it determines that the PowerPoint Skill applies.
2. It loads that Skill's full instructions.
3. It runs the Skill's code to create the presentation.

Step 2 is the second level of progressive disclosure, the scheme in which Skill content is loaded in stages. At the first level, Claude has only each Skill's metadata, its name and description, which it loads at startup to learn what is available.